`banner` is a Claude Desktop configuration key that shows a one-line notice across the top of the app window. Administrators can use it to warn users in their own words before an LLM gateway's spend limit blocks them. If configuration is served per user, for example from a bootstrap server, each user's notice can show that user's own figure, such as "You have used 82% of your monthly budget."